**Q: How do I pre-warm the prompt cache on the Claude API? Is it complicated?**

It takes one small request. In speculative prompt caching, a Claude Cookbook pattern, you send a 1-token request while the user is typing. That request carries the large context in a block marked with `"cache_control": {"type": "ephemeral"}` and sets `max_tokens` to 1. With the Anthropic Python SDK:

```python
from anthropic import AsyncAnthropic

client = AsyncAnthropic()
large_context = "..."  # the document or code the user will ask about
initial_message = {
    "role": "user",
    "content": [
        {
            "type": "text",
            "text": large_context,
            "cache_control": {"type": "ephemeral"},
        }
    ],
}
await client.messages.create(
    model="claude-sonnet-5-5",
    max_tokens=1,
    messages=[initial_message],
)
```

The single sampled token is not the point; the call exists to put the context into the cache. When the real request arrives later with exactly the same context, it reads that context from the warm cache.